**Q: Walk me through the Verification Portal clicks for EFS on Google Cloud, please. We serve Claude to our own clients.**

Start by confirming which Anthropic organization you're signed in to at portal.anthropic.com, because you can't unlink a project yourself later. Then, for Enterprise Frontier Safeguards (EFS, in beta) on Claude models on Google Cloud (Google managed):

1. Open **Linked accounts** and click **Link account**.
2. Pick **Google Cloud** and type in your project ID.
3. Run the gcloud commands the portal displays, then click **I've granted access**.
4. Choose **Customer use** and click **Verify**.

Repeat this for each project you'll use, and avoid any project already serving production traffic, as its requests can be refused during setup.